A contractor is adding tool calls over HTTP to a retailer's Model Context Protocol (MCP) client. So far it posts only the JSON body, and the retailer's load balancer team wants to route without opening that body.

SEP-2243 (created 2026-02-04, Final) lists what a client MUST do when constructing a `tools/call` request on the Streamable HTTP transport. It extracts standard values from the body, such as `method`, `params.name` and `params.uri`, then appends `Mcp-Method` and, if applicable, `Mcp-Name`. Next it inspects the tool's `inputSchema` for properties marked `x-mcp-header`, extracts each value, encodes it (using Base64 when unsafe) and appends `Mcp-Param-{Name}: {Value}`.

For an `execute_sql` tool whose `region` property has `"x-mcp-header": "Region"`, a call with `"region": "us-west1"` carries:

```http
Mcp-Method: tools/call
Mcp-Name: execute_sql
Mcp-Param-Region: us-west1
```

The authoritative requirements live in the current MCP specification; the SEP is the historical design.